If the warning at the top of Claude Code's `/context` output points you to `/clear` where you expected `/compact`, a setting is behind it. The substitution happens in both versions of the warning, the one for exceeding the model's context window (`Context exceeds ... limit`) and the one for passing a compaction window. Each switches to naming `/clear` when you have set `DISABLE_COMPACT`.